**Changing two settings for a single Claude request in C#**

*One call needs a different base URL and a 42-second timeout. Can the Anthropic C# SDK do both in one go?*

Yes. Pass a lambda to `WithOptions`. The lambda receives the current options and returns the modified ones, and a C# `with` expression is a convenient way to construct them. List both properties in the braces, then chain the API call:

```csharp
using System;

var message = await client
    .WithOptions(options =>
        options with
        {
            BaseUrl = "https://example.com",
            Timeout = TimeSpan.FromSeconds(42),
        }
    )
    .Messages.Create(parameters);

Console.WriteLine(message);
```

`BaseUrl` is given as a string and `Timeout` as a `TimeSpan`. In this snippet, `client` is your `AnthropicClient` and `parameters` is a `MessageCreateParams`. The original client keeps its own settings.